**Claude Code lessons inside the Claude API course**

Setting up Claude Code, seeing Claude Code in action, and enhancements with MCP (Model Context Protocol) servers are each the topic of a lesson on Claude Academy. A learner who wants them should look in the course "Building with the Claude API", directly ahead of the material on agents and workflows. The module containing them is titled "Anthropic apps - Claude Code and computer use".